Before sending Anthropic an OAuth client secret or a token for your Model Context Protocol (MCP) server, know who can read it. Running an MCP tunnel in Claude Enterprise doesn't shield such a credential, since the tunnel's TLS session covers just the Anthropic-to-proxy hop. The system able to read credentials sent to Anthropic is Anthropic's content delivery network (CDN).